**Troubleshooting tool confirmations in Claude Managed Agents (beta)**

*Symptom: `user.tool_confirmation` returns a 400 error.*
Look at `evaluated_permission` on the tool-use event you referenced. This field holds the outcome of the call's permission check, and the API accepts a confirmation only when the value is `ask`. A call gets `ask` when its policy is `always_ask`, or when its policy is `auto` and the server could not reach a determination. If the server denied the call under `auto`, sending `"result": "allow"` cannot reverse that: the request is rejected with the 400.

*Symptom: a call waits for approval, but the handler never fires.*
Check whether the handler is triggered by `session.status_idle` and whether the session uses async tools. With async tools, the agent's other work can go on while a call awaits confirmation, and the idle event might never be emitted. Move the trigger to the `agent.tool_use`, `agent.mcp_tool_use`, or `agent.custom_tool_use` event, and confirm the call with that event's ID when it arrives.

*Symptom: an approved call started before an earlier one was answered.*
With async tools this can happen. A call you allow is able to start while an earlier call is still pending.

*Symptom: the client crashes while parsing a tool-use event.*
The event's `evaluation` object names the policy behind the outcome in `type`, and under `auto` it can include a `reason_code`. A parser that raises on an unfamiliar value in either field needs a fallback branch, since clients should tolerate values they do not recognize.

To resolve a waiting call by hand, run `ant beta:sessions connect`. It displays the pending call in your terminal and sends the confirmation event once you allow or deny it.